**Deciding whether a timed-out turn can be resumed**

After the Claude Messages API cuts a request short with `server_timeout`, which happens only when Resumable Messages (beta) is enabled, the application has to find out whether it received a resumption token. There are two outcomes. In one, a token is present and the turn can be resumed with it, which is indicated by the type `available`. In the other, the type is something else and the response carries no token. Both the type and the token are found in `stop_details.resumption`.